**Q: The thing I want on my Asana task lives at a URL, and I have no file to upload. Can the API attach just the link?**

It can. The same endpoint that handles file uploads, `POST /attachments`, also attaches an external link. The asana-api skill's reference in Anthropic's claude-tag-plugins repository says to send four fields with curl's `--form-string` option: `resource_subtype=external`, `parent`, `url` and `name`. The `parent` value is the task's gid, its string identifier in Asana.

```bash
curl "https://app.asana.com/api/1.0/attachments" \
  -H "Authorization: Bearer ${ASANA_TOKEN}" \
  -H "Accept: application/json" \
  --form-string "resource_subtype=external" \
  --form-string "parent=TASK_GID" \
  --form-string "url=https://example.com/spec" \
  --form-string "name=Spec"
```

Because this endpoint takes form fields and not JSON, call `curl` directly.